Some tasks call for computation and not only text: finding a standard deviation, plotting a trend, rewriting a file, or revising a script until it works. On the Claude API, Claude handles such tasks by running Bash and Python in an isolated container, without leaving the conversation. The feature that supplies this container is the code execution tool. One condition comes with it: zero data retention does not apply, since data in the container can be kept for as long as 30 days.